Boat owners at a small marina get a monthly statement built from the dockmaster's log of fuel, power and slip charges. The developer has Claude Sonnet 5.5 add up the lines and reply in JSON at `low` effort, and some totals are off.

Totaling figures from a document, applying a rule and ranking items all take a few steps of working out. On such tasks Claude Sonnet 5.5 often answers without thinking first, particularly at `low` and `medium` effort, the setting that controls how much it thinks.

The remedy depends on how the JSON is requested on the Claude API. With structured outputs, where the response text is JSON matching a schema, use adaptive thinking and either ask the model to think first or move to `xhigh` effort. With JSON requested in the prompt, parse the last JSON value in the response and consider `xhigh` with adaptive thinking.